Every script in a film-subtitling shop wraps its Claude calls in a small helper that appends a line to a shared spreadsheet. New scripts keep forgetting the helper, so the spreadsheet has holes. The lead developer wants Google Cloud itself to note each request sent to Claude Models on Google Cloud (Anthropic managed).

Cloud Audit Logs can do this through its Data Access logs, the log type that covers most of the offering's API routes, including messages, batches, and files. They are off by default, so someone has to enable them:

1. Open the audit log settings of the Google Cloud project.
2. Turn on Data Access logs for the `claude.googleapis.com` service.
3. Select every Data Access log type.

The last step matters because different routes write to different types, and a partial selection leaves some routes unrecorded. The logs cover only requests that pass through `claude.googleapis.com`.